**Q: I came across something called supervisor-review-queue in Anthropic's claude-for-legal repo. What is it for?**

It is a skill in Claude for Law School Clinics, the `legal-clinic` plugin in the claude-for-legal GitHub repository. That plugin serves law school clinics, where law students supervised by clinical professors give free legal services to people who can't afford representation.

The supervisor-review-queue skill is the supervising professor's review queue. Student output waits there for the professor's approval before it goes to a client or a court. The professor uses it to see what is waiting and to approve an item, edit it and then approve it, or return it. It operates only in clinics that chose the "formal review queue" supervision style at setup, and it is dormant elsewhere.